The competitive-brief skill in Anthropic's Marketing plugin names three situations it is meant for. The first is building sales battlecards. The second is looking for positioning gaps and for messaging angles that competitors haven't claimed. The third arises when a competitor makes a move and the user needs to assess what impact it will have. These uses appear in the skill's description in the knowledge-work-plugins repository.